**Q: A department set up its own Claude organization before we centralized. Can I bring it under our parent myself, or do I need Anthropic?**

That depends on the kind of organization. In Claude's centralized management (in beta on Enterprise plans), parent owners and admins invite existing organizations from the Organizations page at admin.claude.com, by selecting "Invite" under Merge organizations.

Invites are self-serve for Claude Platform organizations and Team plans on one of your verified domains. For a Claude Enterprise organization, you have to contact your account team instead. One exception applies during the beta: a Claude Platform organization bought through the AWS or Azure marketplace can't join a parent organization at all.